Months into a trademark dispute, a supervising attorney wants to reconstruct how it began and what has happened since. In Anthropic's claude-for-legal repository, the ip-legal plugin's matter-workspace skill keeps a `history.md` for each matter: an append-only event log with the newest entry at the top, so earlier entries are added to rather than rewritten.

The log starts from a seed written when the matter is created:

```markdown
## [YYYY-MM-DD] — Matter opened

Intake completed. Slug: `[slug]`. Status: active.
```

Below that goes any initial context worth preserving beyond matter.md. The template's example is "Opened in response to watch-service hit on `APEXLEAF` in class 25." Because the most recent entry sits first, the attorney reads the top for the latest event and scrolls to the bottom for the dated opening entry.